**Any working sample projects for the Zoom Video SDK on Linux? Interested in both recording and UI.**

Three GitHub repositories are named by the video-sdk/linux skill of the Zoom plugin in Anthropic's knowledge-work-plugins repository. For raw audio and video capture, look at zoom/videosdk-linux-raw-recording-sample. If you are building an interface with Qt, tanchunsiong/videosdk-linux-qt-quickstart covers Qt6 UI integration. For GTK, tanchunsiong/videosdk-linux-gtk-quickstart demonstrates GTK3 UI integration. The first one fits the recording need, while the two quickstarts cover the UI side.